On opening night, a theatre's stage-management assistant must switch from chatty rehearsal notes to terse cue calls. The current code rewrites the top-level `system` text, and the whole conversation is then billed as if nothing were cached.

The Claude API has an append-only route that keeps the cached prefix: a mid-conversation system message, which is a `role: "system"` message placed inside `messages` while the top-level `system` stays as it was.

```json
{"role": "system", "content": "The show is live. Reply with short cue calls only."}
```

For text that should not persist, such as a note that one actor is late for this scene, use a turn-scoped reminder (`clear_at`) instead. Both forms depend on the model, so confirm that the model in use supports them before relying on either.